Picking the newest release of Claude's web fetch tool does not avoid the default exclusion from Legacy ZDR and EFS ZDR, which are zero data retention arrangements. Every version starting with `web_fetch_20260209` uses dynamic filtering (Claude writes and runs code to cut fetched pages down to relevant information), and that feature triggers the exclusion. A developer disables the filtering by adding `allowed_callers` to the tool entry, shown here in Python:

```python
tools = [
    {
        "type": "web_fetch_20260318",
        "name": "web_fetch",
        "allowed_callers": ["direct"],
    }
]
```

Without that property, the exclusion covers the latest version too, `web_fetch_20260318`.